**Q: MCP Inspector destination guard: OAuth only, or every outbound request?**

Neither. In the MCP Inspector (v2), the destination guard allows only `http` and `https` and refuses link-local and cloud metadata addresses. Besides OAuth discovery, registration, token exchange and revocation, it covers Server Card and AI Catalog requests, which the web client routes through its backend.

Two things fall outside it. The first is the **CORS (this browser)** probe among the hosting checks. The page sends that request itself, because the point is to test the browser's own CORS policy. The second is the MCP endpoint you configured, which the guard never covers.